Delta streaming for Claude Managed Agents reached Anthropic's Ruby SDK in two releases. Threads delta streaming came on 2026-07-22, together with initial session events and model effort, in version 1.57.0. Event delta streaming came earlier, on 2026-06-30, alongside agent and deployment webhook events, scoping of vault credential injection, reverse pagination and agent overrides, and that release was version 1.53.0.